`role_ids` is a field in the example response of the Claude API's Get RBAC Group endpoint, which retrieves an RBAC (role-based access control) Group by ID. The field is an array of role IDs, and the ID shown has the prefix `rbac_role_`:

```json
"role_ids": [
  "rbac_role_016J8xVtKpDq3Wy9ZmN2hR4s"
]
```

Get RBAC Group is one of the beta organization endpoints and is available to Claude Enterprise organizations only.